**Q: I'm pretty new to this. Where do I put a visitor's name and email so the Zoom Virtual Agent web SDK has them?**

Set them on a global object called `window.zoomCampaignSdkConfig`. The Runtime User Context Refresh example in the partner-built Zoom plugin, found in the GitHub repository anthropics/knowledge-work-plugins, holds both configuration and user details in that object:

```javascript
window.zoomCampaignSdkConfig = {
  env: 'us01',
  apikey: 'YOUR_API_KEY',
  firstName: 'Ada',
  email: 'ada@example.com'
};
```

Four fields appear: `env`, which is set to 'us01', then `apikey`, `firstName` and `email`. The values 'Ada' and 'ada@example.com' are sample data, and `YOUR_API_KEY` is a placeholder for your own key. Watch the casing, since `apikey` is all lowercase while `firstName` has a capital N.